Anthropic's "Zero Trust for AI Agents" guide, in Phase 7 of its agent implementation workflow on safeguarding agent memory, states that server-side retention defaults to 30 days for enterprise deployments. The figure is given as a default and is tied to enterprise deployments. It appears alongside the guide's discussion of context retention policies and checkpoints, and the guide points readers to data usage and checkpointing pages for more information.